A user-defined tool on the Claude API is visible to Claude in only two ways: through the schema that the developer provided and through the result that the application returned. The implementation is never sent to the model. For a tool that runs a database query, Claude receives the schema and the returned output, and the code that performs the query remains in the application.